A language-learning app's memory consolidation keeps ending in failure, and the developer suspects the data that she handed it. The job is a dream, the research-preview Claude Managed Agents feature that reads a memory store and past sessions to produce a reorganized store. The dream's `error.type` names the cause, and three values point at the inputs:

- `input_memory_store_too_large` means the input store is bigger than the pipeline's size limit allows.
- `input_memory_store_unavailable` means the input store was archived or deleted after the dream was created.
- `input_session_unavailable` means one of the input sessions was deleted after the dream was created.

The first concerns how much the store holds. The other two tell her that something disappeared after creation, so she should look at whatever process archives or deletes her stores or deletes her sessions.